"We run Claude on Google Cloud" is all the ticket says. A contractor has been hired to add timetable reading to a commuter rail app, where riders ask questions about PDF schedules, and she cannot design it until she learns which offering the client means.

Two exist, and they treat PDFs differently. Claude Models on Google Cloud (Anthropic managed) supports PDFs through both the Messages API and Managed Agents. Claude Models on Google Cloud (Google managed) supports them through the Messages API, with base64 sources only. Both cover all models.

If the client is on the Google managed offering, the design is a Messages API request whose `document` block has a `source` with `"type": "base64"`, `"media_type": "application/pdf"` and the encoded timetable in `data`. On the Anthropic managed offering, the base64-only condition is not attached, and she can also build on Managed Agents.